A budgeting app's chat assistant answers spending questions with walls of numbers that appear all at once. The developer wants text that flows in as it is written and charts that users can interact with, placed right in the conversation.

The CopilotKit (AG-UI) quickstart for Claude Managed Agents (beta) demonstrates both. It is a personal finance assistant in a CopilotKit chat. The AG-UI adapter for Claude Managed Agents maps each chat thread to a managed session, a running agent instance that holds the transcript, and it streams replies token by token. Custom tools render interactive charts inline in the conversation.

The complete, runnable app sits in the `anthropics/claude-quickstarts` GitHub repository under `managed-agents/copilot-kit-ag-ui`. CopilotKit renders the chat surface there, and the session runs the agent loop server-side.